**How do I watch a Managed Agents session on Amazon Bedrock as it runs? I have the session's ID and want a live feed of what happens.**

Open the Stream Events endpoint, which is part of the beta Claude API for Managed Agents on Amazon Bedrock:

```http
GET /anthropic/v1/sessions/{session_id}/events/stream
```

Put your session's ID in the `session_id` path parameter, which tells the endpoint which session to stream from. The response delivers the session's events as server-sent events. The stream mixes many kinds of event, among them user messages, agent responses, tool calls and their results, errors, and status changes such as `session.status_running`. The `anthropic-version` and `anthropic-beta` headers are both optional on this endpoint.